A backend developer named Mei can already show users the names of the templates on her team's Model Context Protocol (MCP) server. What she lacks is the next step: when a user picks one and supplies a value, she needs the finished messages to send to the model.

Those templates are MCP prompts, and a Python MCP client fetches one with a `get_prompt` method. It accepts a prompt name and a dictionary of string arguments, calls the session's `get_prompt()`, and returns the `messages` attribute of the result:

```python
async def get_prompt(self, prompt_name, args: dict[str, str]):
    result = await self.session().get_prompt(prompt_name, args)
    return result.messages
```

The type `dict[str, str]` means both keys and values are strings. Mei receives messages with her values already interpolated into the template.